**New headers in the proxy log**

Tomás administers the outbound proxy at an insurance company. After a team updates its Java service from version 0.1.0 of Anthropic's library, he notices extra timeout-related headers on requests to Claude and asks where they come from. The team's developer also finds that some fixed-value types are gone.

Both observations match Anthropic Java SDK 0.2.0, released on 2025-02-12. In that version the client began sending client-side timeout headers. The same release removed unnecessary enums, which are Java types with a fixed set of named values.

Tomás records the headers as expected behavior of the SDK from 0.2.0. The developer checks any code that referred to the removed enums. If the team wants finer control over timeouts, granular timeout configuration arrived later, in version 0.6.0 on 2025-03-05.